**Reference: The 22 Tools of the Granola Plugin for Claude**

The Claude Marketplace listing for Granola, a meeting notepad whose plugin gives Claude a user's meeting context, names 22 tools. Sorted by what their names indicate, they fall into four groups.

*Finding and reading meeting content (7 tools)*
- `search_meetings`
- `search_transcripts`
- `get_meetings`
- `get_meeting_transcript`
- `get_agent_brief`
- `get_meeting_attachment`
- `query_granola_meetings`

*Folders (5 tools)*
- `list_meeting_folders`
- `create_folder`
- `update_folder`
- `add_note_to_folder`
- `remove_note_from_folder`

*Creating and editing notes (6 tools)*
- `create_meeting_note_from_transcript`
- `generate_summary`
- `list_templates`
- `update_private_notes`
- `update_meeting_title`
- `update_summary`

*Account (4 tools)*
- `get_account_info`
- `give_feedback`
- `sign_out`
- `switch_workspace`

Several naming patterns help in remembering the set. Two tools begin with `search_`, one for meetings and one for transcripts. Four begin with `get_`, followed by `meetings`, `meeting_transcript`, `agent_brief` and `meeting_attachment`, and a fifth, `get_account_info`, belongs to the account group. Four begin with `update_`: one concerns a folder, while the other three concern private notes, a meeting title and a summary. Two begin with `list_`, for meeting folders and for templates, and two begin with `create_`, for a folder and for a meeting note made from a transcript.

Two conditions from the listing apply when these tools are in use. Transcripts and full meeting history need a Granola Business or Enterprise plan, and Claude sees only notes that the user can already access in Granola.